Kofi writes the backend for a travel agency's booking bot and would like one parser for mouse and tab calls coming back from Claude, not five separate ones. He wonders how much those calls have in common.

In the Claude Messages API, the tool use blocks for the browser tools `left_click`, `left_click_drag`, `left_mouse_down`, `left_mouse_up` and `list_tabs` all have the same shape. Types such as `BrowserLeftClickToolUseBlock` and `BrowserListTabsToolUseBlock` carry these fields:

- `type`, which is `"tool_use"`
- `id`, a string matching `^[a-zA-Z0-9_-]+$`
- `caller`, recording who invoked the call
- `input`, the tool's own input object
- `name`, equal to the tool name, for example `"left_click_drag"`
- `toolset_name`, which is `"browser"`

Kofi can read the shared fields once and branch on `name` to interpret `input`, since that part differs by tool, for example `BrowserLeftClickDragInput` for `left_click_drag`.